# Decision Guide: Should This Task Go to a Claude Agent?

Use these questions before handing a job to an agent built on Claude. They follow the reasoning of the Claude Academy course "Claude with Amazon Bedrock", which treats two agents as reference points: Claude Code, for coding work, and Computer Use, for operating an interface such as a web application.

**Is the work complex and valuable?**
Agents excel at knowledge-intensive, high-value problems. If the task calls for real expertise, as writing code does, it passes this check.

**What happens if the agent gets it wrong?**
- *The mistake can be caught and fixed without major damage.* An agent is a good fit. Coding lands here, because errors in code can be found and corrected without catastrophic consequences.
- *The mistake could have serious economic or safety impacts.* Do not use an agent. High-stakes decisions of this kind fall outside what agents should handle.

**How does the error cost compare with the reference agents?**
The two are close but not identical. For Computer Use, the cost of an error is very low. For Claude Code, it is low but not negligible. Both tackle complex problems in which mistakes stay manageable, so a candidate task should have the same property.

**Can the task run as a tool loop with a finish line?**
Claude Code and Computer Use both do their work through heavy use of tools, calling them again and again until the success criteria are reached or an error stops the run. Check that your task can be carried out through tools, and that you can state what success looks like.